**Case study: a pilot channel inside a workspace where Claude is off**

A logistics company on Claude Enterprise wants to try Claude Tag, Claude's teammate role in Slack, in a single channel called #routing-pilot. It uses the Claude Tag API, which is in beta and limited to Enterprise organizations.

The plan depends on how settings flow. At the top sit the organization's Slack defaults, kept in claude.ai. Each workspace inherits from those defaults, and each channel inherits from its workspace. No single rule governs all of this: every setting has an inheritance rule of its own, so the team looked at each one separately.

For whether Claude is on, the channel can depart from its parent. The workspace keeps Claude off, and #routing-pilot turns it on. Instructions work another way. The workspace says "Keep answers brief." and the pilot channel's instructions are added to that text.

Tools come from a Claude Tag Bundle, a named set of access to the company's tools. The API can attach a Bundle to a workspace or to a channel, and the team chose the channel to match the pilot's scope. The API can also change the Bundle's GitHub repositories, allowed or blocked domains, service credentials, loaded plugins and instructions as the pilot develops.

To verify the pilot, an engineer compared it with a neighboring channel's `slack_channel` object. There, `settings` showed `enabled` as `null`. Because `settings` lists only values stored on the channel, and `sources` names the level that each stored value comes from, `null` meant the neighbor inherits whether Claude is on. She confirmed the result by reading what applies in that channel.